**My Go service handles memory stores in Claude Managed Agents. I have `Memories.Delete`, so I went looking for `MemoryVersions.Delete` and found nothing. What am I supposed to call?**

`Redact`. Memory Versions in Claude Managed Agents (beta) support neither `delete` nor `archive`, and `redact` is the operation offered in their place. The Go SDK has three methods under `client.Beta.MemoryStores.MemoryVersions`: `List`, `Get` and `Redact`. In Python and TypeScript the equivalents are `client.beta.memory_stores.memory_versions.list`, `retrieve` and `redact`. The neighboring resources behave differently, which explains the surprise: Memories are `delete`-only, and Memory Stores accept both `delete` and `archive`. Memory store endpoints use the `agent-memory-2026-07-22` beta header, which the SDK sets for you.